**Travel Itineraries as Working Documents in Claude**

An itinerary that Claude builds is meant to be consulted during the trip, at the moment a traveler decides what to do next. It is organized day by day and formatted for a phone screen. It carries realistic timing, navigation tips, addresses that work with map apps, and alternatives for when a first choice is full. Claude Academy files this use case under personal tasks in Claude and estimates about 15 minutes for it.

Accuracy depends on web search, the capability that lets Claude look up current travel information, reviews and operating hours. Web search should be enabled before the request is made. The new Claude experience is the exception: it has no web search toggle, and Claude searches the web when a search helps.

After searching for current recommendations, Claude filters the findings through the criteria the traveler supplied. Someone visiting Lisbon for Manueline and Pombaline architecture, neighborhood restaurants and only exceptional museums receives a plan built around those interests, not a comprehensive list of attractions. The resulting schedule uses actual walking distances, includes backup options, and arrives in an editable format that can be updated as plans change.

The plan does not have to stay in the document. Claude can create event entries directly in a user's calendar, which turns itinerary ideas into scheduled events with realistic timing. A follow-up message in the same conversation is enough to ask for it:

```
Add all activities from my itinerary to my Google Calendar with location details and event notes.
```